Code w/ Claude 2026 Tokyo ran its sessions primarily in English. Some were presented in Japanese, and these were marked on the agenda; "How to integrate Claude into your daily life" and "The last mile is the spec" were among them. Live simultaneous interpretation was available in both directions throughout the event. Office hours were held in English.